**Web embed for Zoom meetings. I want it to look like the regular Zoom web client, and custom UI isn't a priority. Client View fits, right?**

Yes, with one more condition to check. The Client View (Basic) example in the Zoom plugin for Claude, found under `partner-built/zoom-plugin` in the `anthropics/knowledge-work-plugins` repository, lists two points for when to use Client View in the Zoom Meeting SDK for the web. The first is that you want the classic Zoom Web Client look. The second is that you are OK with callback-style APIs and less UI customization. Your description already covers the appearance and the limited customization, so what remains is whether you accept working with callback-style APIs.